**Q: We found a gage that was out of its calibration period. I've been telling my team that everything it checked since then is in question, not only the parts that failed. Does Claude for Manufacturing agree?**

It does. For a gage whose calibration lapsed, the `ncr-writeup` skill in Anthropic's Claude for Manufacturing plugin, which writes nonconformance reports, treats every inspection that gage performed since the lapse as suspect. The scope therefore follows the gage's inspections from the lapse onward. The skill's scope-and-containment reference calls a lapsed gage calibration "one of the most common audit findings there is," and it warns that the scope is usually much larger than anyone first assumes.